The `infringement-triage` skill in the ip-legal plugin of Anthropic's claude-for-legal repository has Claude ask up front, "Which right are we triaging?" Five options follow. Trademark covers confusion, dilution or false advertising. Copyright covers substantial similarity, fair use and the DMCA safe harbor. Patent covers a claim-chart first pass with a literal read plus the doctrine of equivalents. Trade secret covers secrecy, reasonable measures and misappropriation. The fifth option is mixed / not sure, where the user describes the facts.